The MIP label, in full a Microsoft Purview sensitivity label, is one of the file details visible through Claude's Compliance API. The Activity Feed at `GET /v1/compliance/activities` shows these labels for files that members upload, and it covers two upload destinations: chats and projects. Calling the feed requires the `read:compliance_activities` scope on a Compliance Access Key or an Admin API key.